**Why many skills make a long list in a monorepo**

When packages across a monorepo each ship their own procedures, Claude Code can end up comparing a large number of candidates. The candidates are skills, and the comparison uses each discovered skill's name and description. The bodies of unselected skills stay out of context, because full content loads solely for the skill Claude picks. What grows with the repository is the list that Claude reads before choosing.